**Porting my Agent SDK app from TypeScript to Python. I kept the try/except around `receive_response()` to catch error results, but it never fires. Why?**

The two SDKs behave differently here. In TypeScript, the loop over `query()` yields an error result and then throws when that result ends the last response. In Python, `receive_response()` on a `ClaudeSDKClient` yields the error result and raises nothing, so an `except` block won't see it.

Detect it by reading the `subtype` of the `ResultMessage` that ends the response:

```python
async for message in client.receive_response():
    if isinstance(message, ResultMessage):
        if message.subtype == "error_during_execution":
            print("The response ended in an error result")
```

`error_during_execution` is one example of a subtype, and `success` is another.